**Q: I assumed that giving Claude my own tool meant running a separate MCP server and connecting to it. Is that required with the TypeScript Agent SDK?**

No. The TypeScript Claude Agent SDK has an in-process MCP (Model Context Protocol) server for this. Define the tool with `tool()`, wrap it with `createSdkMcpServer`, and give the server a `name`, a `version` and a `tools` array:

```typescript
import { tool, createSdkMcpServer } from "@anthropic-ai/claude-agent-sdk";
import { z } from "zod";

const convert = tool(
  "convert_units",
  "Convert a value from one unit to another",
  { value: z.number().describe("Value in kilograms") },
  async (args) => ({
    content: [{ type: "text", text: `${args.value * 2.20462} pounds` }]
  })
);

const converterServer = createSdkMcpServer({
  name: "converter",
  version: "1.0.0",
  tools: [convert]
});
```

Creating the server is not the last step. Pass it to `query` through the options, as `mcpServers: { converter: converterServer }`, to register the tool with Claude. One server can hold several tools side by side.